Yusuf supports a research lab where Claude Code keeps failing with messages about certificates. Because one appears during login, he has been treating them as account problems and asking people to sign in again.

Claude Code classes certificate failures as network errors. The group includes:

- `SSL certificate verification failed`
- `Self-signed certificate detected`
- `unable to get local issuer certificate`
- `SSL certificate error (...)` during login or startup
- an SSL certificate error containing `PERMITTED_VIOLATION`, `EXCLUDED_VIOLATION`, `NAME_CONSTRAINTS_WITHOUT_SANS` or `UNSUPPORTED_CONSTRAINT_TYPE`

Even the login-time message belongs with network errors rather than authentication errors, so Yusuf routes these tickets to network troubleshooting. The classification holds for the Claude Code CLI, the Desktop app and cloud sessions, since all three wrap the same CLI.